Four places in the test output for a Claude-powered knitting-shop inventory assistant all track "reply was in English" when the developer cares about correct stock counts. The developer starts hunting for four separate settings to change.

Only one thing needs changing. In the report tooling for evals built with `/claude-api build-eval`, these four outputs all follow the eval's headline metric, its one lead score:

- the Summary tab
- the lite report
- the trajectory file
- `--verify`

The headline comes from the order of the `metrics` list in `.claude/hillclimb/<flow>/_state.json`. It is the first entry with `kind: "binary"`, or the first entry when none is binary. If the stock-count check is binary and moves ahead of the language check, all four outputs track stock counts.